An IT administrator at a design agency gets a complaint from a developer: notes that one Claude Code session sends to another on the same laptop sometimes vanish, and nothing on screen explains it. A colleague with the same workflow sees a clear notice whenever that happens.

The installed version may explain the difference. These notes are cross-session messages, which Claude sends to another of your sessions, and the receiving session's inbox can discard one before Claude there reads it, for example when its queue of undelivered peer messages is full. Before Claude Code v2.1.238, the sending session got no report when that happened. From v2.1.238 on, the sender sees a line beginning `Cross-session message was dropped at the recipient session's inbox`, naming the recipient and any reason it gave. If the developer's installation predates v2.1.238, upgrading makes those drops visible.